**What is the UserTesting plugin in the Claude marketplace for?**

The UserTesting plugin, listed in the Claude marketplace, connects UserTesting to an AI workflow. Its listing names two purposes for that connection: building and launching tests, and accessing customer insights. Both are meant to happen without the user leaving the tools they already work in. The plugin's tagline sums up the idea in one line: "Real customer insight in your AI workflow." On the marketplace page, the plugin is offered through an "Add to Claude" link.